**I inherited an MCP tunnel from a colleague who left. How can I tell whether it dates from the research preview?**

Look at the tunnel's page in claude.ai. Any one of three signs marks a research preview tunnel: a **Beta** badge, a **Beta token**, or a missing **Connect tokens** section. That section is where an Owner creates connect tokens, the credentials that tunnel clients connect with.

If you spot one of these signs, pause before following the Claude Enterprise setup for deploying the tunnel stack to Kubernetes with Helm, Argo CD, `kubectl apply`, or Kustomize. Read the guidance called "Upgrading from research preview" first, since it's the starting point for organizations that already have such a tunnel.